Ngozi writes a savings calculator for a credit union's Claude assistant. Her backend understands only four compounding schedules, and she has been listing them in a long sentence inside the parameter's description. A JSON Schema `enum`, which is a list of the allowed values, states that set directly in the tool definition. The Claude Cookbook's Python recipe "Tool search with embeddings" handles this case in its `calculate_compound_interest` tool:

```python
"frequency": {
    "type": "string",
    "enum": ["daily", "monthly", "quarterly", "annually"],
    "description": "Compounding frequency",
},
```

The entry sits under `properties` in the tool's `input_schema`. Because the choices live in `enum`, the description shrinks to two words. In that tool `frequency` stays optional, since `required` lists only `principal`, `rate` and `years`. The recipe's `get_weather` tool applies the same device to `unit`, with the values `"celsius"` and `"fahrenheit"`.